**RAG chunks and Claude citations: plain text or custom content?**

*My retrieval pipeline already returns chunks. Which document type should hold them when I enable citations on the Claude API?*

Decide by how finely Claude should cite your retrieval-augmented generation (RAG) chunks.

To let Claude cite specific sentences inside a chunk, put each chunk into its own plain text document. The API splits plain text into sentences, and citations give a character index range.

To prevent any further chunking, or to customize additional chunking yourself, put the chunks into one or more custom content documents. These consist of content blocks you supply, which the API leaves unsplit, and citations give a content block index range.

Either way, set `citations.enabled=true` on every document in the request.